After a media company moved its developers onto a shared relay server, Claude Code began to sit motionless after each prompt. The engineer who runs the relay had set it to collect each whole reply before passing it on, because that made logging simpler.

That buffering is the problem. Claude Code reads each streaming inference response event by event as it arrives, so the way an LLM gateway relays the stream determines what the user sees. If the gateway buffers a response until it is complete, Claude Code stalls.

The fix is on the gateway: relay each event to Claude Code as it comes from the upstream, and turn off response buffering on the inference routes. Holding bytes back carries a second risk, because Claude Code aborts a streaming response once no bytes reach it for longer than its streaming idle timeout.